After a dependency bump, a meeting-summary bot for a coworking space stopped getting a usable message back from Claude. The variable that should hold the reply now holds a coroutine. The bot calls Claude through `AsyncAnthropic` and keeps the HTTP response around to look at its headers.

The cause is a breaking change in version 1.x of the `anthropic` Python SDK. On `AsyncAnthropic` and the other `Async*` platform clients, `.with_raw_response` returns an `AsyncAPIResponse`, and its four body-reading methods, `parse()`, `json()`, `text()` and `read()`, are coroutines. Each one needs `await`.

```python
raw = await client.messages.with_raw_response.create(...)

# 0.x
message = raw.parse()

# 1.x
message = await raw.parse()
```

Awaiting the `create` call is not enough, because reading the body is a separate awaited step. On the sync client, `raw.parse()` is still called without `await`.